After settling on an inexpensive Claude API configuration for a school newsletter translator, a developer hears a colleague ask how good the output could be if price didn't matter. The search never tried the most capable tier.

That gap is built in. A model × effort cost walk tests tier-and-effort pairings against a quality floor and prunes by cost, so it never fires the expensive corner and leaves the quality ceiling unmeasured. The fix is a declared quality probe, a run labelled as measuring the ceiling rather than competing on cost.

A replay of one measured ordinary-workload migration shows the split. The walk reached the cost winner in two cells without the frontier tier. The frontier-tier cell that the real program had run filled the quality-probe role instead. The developer can answer the colleague by declaring such a probe and running it on the translator's eval.